A volunteer maintaining a food bank's website has two jobs this week: adding a sign-up screen and fixing a background script that no visitor ever sees. She wonders whether both need a visual planning step. In Harness Loop by Thinh Le, a plugin in the Claude plugin marketplace, that step is the harness-ui-design skill, stage 1 of the Harness loop, and its listing marks it as conditional. It is used before building or changing a user-facing interface, which the listing spells out as new screens, visual changes, or a project's first design system. The skill fixes things such as tokens, type scale and layout. Her sign-up screen is a new screen, so she uses harness-ui-design before building it. The background script changes no user-facing interface, so it falls outside the stated condition.